**Two ways to configure the Zoom S2S OAuth with Redis example: `.env` and Docker Compose**

The partner-built Zoom plugin in anthropics/knowledge-work-plugins has an oauth skill example called "S2S OAuth with Redis Caching (Production Pattern)", an Express app that uses Server-to-Server OAuth and caches its Zoom token in Redis. It shows its settings in a `.env` file and again in a `docker-compose.yml`.

| Setting | `.env` file | Compose `app` service |
|---|---|---|
| `ZOOM_ACCOUNT_ID`, `ZOOM_CLIENT_ID`, `ZOOM_CLIENT_SECRET` | Written in the file | Passed in from the environment |
| `REDIS_URL` | `redis://YOUR_REDIS_HOST:6379` | `redis://redis:6379` |
| Port | `PORT=8080` | Mapped as `"8080:8080"` |

The `.env` file has five variables, and its Redis address contains a placeholder for the host. In the Compose file, which declares version '3.8', the host in that address is `redis`, the name of the service that runs `redis:7-alpine` on port 6379. The `app` service lists that service under `depends_on`.

```yaml
version: '3.8'
services:
  redis:
    image: redis:7-alpine
    ports:
      - "6379:6379"
  
  app:
    build: .
    ports:
      - "8080:8080"
    environment:
      - ZOOM_ACCOUNT_ID=${ZOOM_ACCOUNT_ID}
      - ZOOM_CLIENT_ID=${ZOOM_CLIENT_ID}
      - ZOOM_CLIENT_SECRET=${ZOOM_CLIENT_SECRET}
      - REDIS_URL=redis://redis:6379
    depends_on:
      - redis
```

The `app` service is built from `.`, and the example supplies a Dockerfile for the app. That Dockerfile begins `FROM node:18` and sets `WORKDIR /app`. It copies `package*.json`, runs `npm install`, copies the remaining source and starts the app with `CMD ["node", "index.js"]`.